Access, sign-off and spending are the three limits a customer sets on AI in monday, according to the product's Claude Marketplace listing. The customer decides each of them. The same listing says the work happens on the customer's own docs, boards, meetings and data: "It all runs on your own docs, boards, meetings, and data, and you decide what AI can access, sign off on, and spend." monday is listed there as an AI workspace powered by Claude.